Every morning a site reliability engineer wants her triage agent to begin on its own with the same opening request. She put that opening line into the agent's definition, then had her main agent delegate to it as a helper, and the line was never sent.

That is how the `initialPrompt` field of a Claude Agent SDK `AgentDefinition` works. Its text is auto-submitted as the first user turn only when the agent runs as the main thread agent. When the same agent is invoked as a subagent, meaning a separate instance spawned by the main agent, the field is ignored. In TypeScript:

```typescript
const agents = {
  triage: {
    description: "Triages overnight error logs.",
    prompt: "You triage error logs by severity.",
    initialPrompt: "List the overnight errors, worst first."
  }
};
```

As a subagent, `triage` instead receives its own `prompt` and the Agent tool's prompt string.